A link to the staging site of a wedding-planning tool gets forwarded around the office, and a designer tries the button for logging in with a Claude account. She reports a message saying that the app is in testing and asks whether something is broken.

Nothing is broken. A Sign in with Claude OAuth app starts in testing, where only people on its **Test users** list can sign in. Anyone else sees that message, and if they return to your app, the app receives `access_denied`. Being a colleague doesn't exempt someone, so the app's code should expect that value during testing.

To let the designer in, add her Claude account email address under **Test users** on the app's **Settings** tab in the Claude Console and click **Save changes**. The list holds up to 10 people. Sign in with Claude is a Beta Service.